Before choosing a Claude model for a recipe-recommendation feature, a product engineer wants to be sure that her comparison numbers came from the models named in the column headers. The run finished without errors, and she is inclined to treat that as proof.

A clean run is not proof. Silent model substitution, such as a provider fallback or a capacity reroute, may not surface anywhere else, and a score served by the wrong model measures nothing.

Two checks cover the risk. The first is per call: read `model` from each response and fail the attempt on a mismatch beyond documented alias-to-snapshot resolution. The second is done once, in aggregate. Where the provider exposes usage or billing records, she cross-checks the run's totals against them. That second check depends on such records being available, and it supplements the per-call assertion.